# Worked example: offboarding a tenant administrator in Claude for Government

Dana and Luis are both tenant administrators for their agency, meaning that both are on the membership list that grants access to the Claude for Government tenant admin portal. Dana is leaving at the end of the week.

**Dana tries to tidy up first.** She wants to take her own name off the list, but a tenant administrator cannot remove themselves. The job falls to another tenant administrator, so she asks Luis.

**The directory team deactivates her account.** Luis does not treat this as sufficient. Deactivating someone in the agency's directory leaves their name on the tenant administrator list, so a departing administrator has to be removed on the Admins page.

**Luis removes her.** He clicks **Remove** next to Dana's name, and her tenant admin access is revoked immediately. The removal itself is narrow: it ends access to the tenant admin portal but does not take away the person's account or any organization role they hold. It also ends the ability to use an emailed sign-in link, except for someone who is an organization's Primary Owner. Dana is not a Primary Owner, so that option is gone for her.

**Luis deals with her keys.** Dana created one admin API key and was given a second. Removing her disabled neither of them, because an admin API key that a removed administrator created or was given goes on working until someone revokes it. Luis revokes both keys as the last step of the offboarding.